`low` and `medium` are the two most token-efficient levels of Claude Platform's effort parameter, which sets how many tokens Claude spends responding. `low` is the most efficient: it brings significant token savings with some reduction in capability, and it fits simpler tasks that need the best speed and lowest costs, such as subagents. `medium` is the balanced level, with moderate token savings for agentic tasks that weigh speed, cost and performance together. These descriptions are general, and a model's own recommended levels override them where they differ.